**If I hand Claude Code a settings file on the command line, does it wipe out everything in my normal `settings.json`? I only want to change a couple of values for one run.**

No, your other values survive. The `--settings` flag takes either a path to a settings JSON file or an inline JSON string:

```bash
claude --settings ./settings.json
```

For that session, values you pass override the same keys in your `settings.json` files, and any key you leave out keeps its file-based value. Lists are the exception to plain overriding: most lists merge with the ones in your files. If you pass a path, it must point to a regular file no larger than 2 MiB.